**Worked example: following a Stagehand request through its workflow**

Stagehand, the browser automation plugin for Claude Code, is used by asking Claude to perform web tasks in plain language. One example prompt from its Claude marketplace listing concerns a developer's own application:

> "Open my app at localhost:3000 and test the login flow"

The request contains no commands. Under the hood, the plugin relies on a CLI-based `browse` command and a structured snapshot workflow, and the prompt can be mapped onto that workflow's four stages. First a URL is opened, in this case the app at localhost:3000. Next the accessibility tree, a structured description of the page's elements, is captured to obtain element references. The third stage interacts with those elements, which here are the ones that make up the login flow. The last stage verifies the results.

A second listed prompt is about gathering data:

> "Extract all product prices from this e-commerce page"

The same sequence of opening, capturing, interacting and verifying underlies it. Where content is divided across several pages, the plugin handles pagination automatically. It also takes care of tab management and session cleanup on its own, so those chores are not part of what the user has to spell out.

The listing's remaining examples show the range of tasks: summarizing the top 5 stories at https://news.ycombinator.com, filling out the contact form on example.com, and taking a screenshot of a homepage to check if the hero banner is visible.